Claude Platform on AWS serves the beta Retrieve a Memory Store endpoint at `aws-external-anthropic.$AWS_REGION.api.aws`. It returns a memory store, a named container for agent memories in Claude Managed Agents. The curl request is signed with AWS SigV4 using AWS credentials and a session token, and it carries the workspace ID in the `anthropic-workspace-id` header.

```bash
curl https://aws-external-anthropic.$AWS_REGION.api.aws/v1/memory_stores/$MEMORY_STORE_ID \
    -H 'anthropic-version: 2026-10-21' \
    -H 'anthropic-beta: agent-memory-2026-07-22' \
    --aws-sigv4 "aws:amz:$AWS_REGION:aws-external-anthropic" \
    --user "$AWS_ACCESS_KEY_ID:$AWS_SECRET_ACCESS_KEY" \
    -H "x-amz-security-token: $AWS_SESSION_TOKEN" \
    -H "anthropic-workspace-id: $ANTHROPIC_AWS_WORKSPACE_ID"
```